After a directory sync, the IT lead at a municipal water utility wants to know which staff came across from the identity provider but still have no linked account in Claude for Government. His plan was to compare a staff roster against each organization's members.

The Identity and access page already keeps that list. It is called **Synced, not routed**, and it sits in the **Provisioning rules (SCIM)** section, which the console shows once SCIM is connected. It lists directory entries not yet linked to an account.

What an entry means depends on the person. A new hire on the list can sign in once a sign-in rule covers them (these match on email domain) or a provisioning rule places them (these match on synced directory groups). Someone on the list who already has an account keeps signing in.